"Who turned this off for the pastry team?" a manager at a bakery chain asks. The developer of the internal plugin catalog checks the plugin record, sees a modification date from weeks ago, and finds no name on the access rule.

Both observations match how the Plugins API works. Changing an installation setting, the rule for who can use an organization-owned plugin, does not alter the plugin's `updated_at`. The setting itself records no actor either.

The change is recorded on the Compliance API Activity Feed. Look there for the `plugin_installation_preference_updated` activity event, which carries the actor. A "changed by" column in the catalog should draw on that event, and the catalog should not read an old plugin `updated_at` as proof that access stayed the same.

The Plugins API takes an Enterprise Admin API key and is for Claude Enterprise organizations, not Claude Console organizations or those with HIPAA readiness enabled.